It is tempting to paste in an API key when a Ruby script that relies on an `ant` CLI sign-in starts getting 401 errors from the Claude API. Don't, because the sign-in is still valid. The `anthropic` gem, through at least version 2.22.0, reads the sign-in without ever renewing it, and calls break after the `expires` time listed by `ant auth status`. Running `ant models list` performs the renewal. Should that command fail, a fresh `ant auth login` is the next step.